**Q: My CLAUDE.md says "always format after editing," so Claude Code has to do it every time, right? I'm about to leave a long run going overnight.**

No. A line in CLAUDE.md is a request, and Claude will usually follow it, but "usually" leaves room for a miss on a run that nobody is watching. If the rule must never be skipped, make it a hook. A hook in Claude Code is deterministic code that runs at a fixed point in the agentic loop, the cycle in which prompts arrive, tools get called and turns end. Since the code fires at that point regardless of what Claude decides, the behavior is guaranteed. For formatting after edits, the usual spot is the PostToolUse hook, which fires after a successful tool call.